**`char_location`, `page_location` and `content_block_location` fields**

These are the three document citation types that can appear in the `citations` array of a `text` block in a Claude Messages API response. All of them carry `cited_text`, `document_index`, `document_title` and `file_id`, and the last two may be null. They differ in the pair of numbers that marks the cited range:

- `char_location`: `start_char_index` and `end_char_index`
- `page_location`: `start_page_number` and `end_page_number`
- `content_block_location`: `start_block_index` and `end_block_index`